At $4.00 USD per million input tokens, a 108,000-token agreement costs $0.432 to read, and at $20.00 USD per million output tokens, a 6,200-token summary adds $0.124. Anthropic gives those token counts for Claude Opus 5.5 in its legal summarization estimate. Token counts can differ on another model, so the result carries over as an approximation, not an exact figure, even where the rates are unchanged. The model that shares those two rates with Opus 5.5 is Claude Opus 5.6.